**How long do session transcripts stick around?**

*Just getting started with agents. Who clears out old session transcripts, and does zero data retention apply to them?*

You clear them out. A session in Claude Managed Agents (beta) is a stateful resource, and its transcript persists until you delete it. As for zero data retention (ZDR), Managed Agents is not eligible. One exception exists: self-hosted Managed Agents under Legacy ZDR. Both parts of that exception matter, because it names self-hosted deployments and Legacy ZDR together. Outside that case, treat Managed Agents as not ZDR-eligible, and delete transcripts yourself when you no longer want them kept.